`seen_event_ids` is an application-side set that a Python handler for Claude Managed Agents webhooks can keep in order to skip retries. It stores `event.id`, which identifies the event and not the delivery, so every retry carries the same value. With `event` returned by the beta method `client.beta.webhooks.unwrap()`:

```python
if event.id in seen_event_ids:
    return "", 204
seen_event_ids.add(event.id)
```

A repeated ID is acknowledged with 204 and ignored, while a new ID is recorded and then processed.